An administrator is wiping the Claude Science desktop app, closed since standalone access ended December 16, 2026 (January 8, 2027 for Enterprise), from two Windows PCs. Both store projects in a custom folder, and she expects identical results.

What `claude-science uninstall --purge` deletes depends on the version, so she checks each PC first:

```
claude-science --version
```

- **0.1.73 and later** list what they delete and ask her to type `yes`. They delete `%USERPROFILE%\.claude-science`, with the sign-in, environments, and any projects from before another data location was set. A data location outside that folder is kept.
- **0.1.72 and earlier** don't ask. They delete the folder shown under **Settings > Storage > Data location**. If that's another folder, `%USERPROFILE%\.claude-science` stays.

Deletion is permanent, includes a user's own files in the deleted folder, and skips the Recycle Bin.